An IT engineer at a furniture retailer keeps a spreadsheet of how the company's Claude settings ought to look and checks it by hand each month. She wants a ready-made comparison, but she worries that such a tool might flip switches on her behalf.

The Security posture page in claude.ai does this comparison. It lines up the organization's Claude settings against Anthropic's recommended security controls. It reports on the settings and does not change them, so looking at it leaves her configuration as it was.

To find it, she opens **Organization settings** in claude.ai and picks the sidebar item **Security posture**. The page that opens is headed **Security Center**. The two labels refer to the same place, so her internal how-to note should mention both.